About to queue five background tasks, Ibrahim wants them all on a different model, and he also needs to sign in again. He expects to have to open a session to do either.

Both can be done from the list. In Claude Code's agent view (research preview, opened with `claude agents`), text in the bottom input usually starts a new session, but a small set of commands run in agent view itself:

* `/model`, `/effort`, and `/fast` set what the sessions he dispatches next start with. `/effort` and `/fast` require Claude Code v2.1.299 or later.
* `/login` opens the sign-in dialog without attaching to a session.
* `/logout` signs him out.
* A bare `/resume`, or `/continue`, opens a picker of the repository's past sessions.
* `/exit` and `/quit` close agent view.

He runs `/login`, then `/model`, and then dispatches the five prompts.